Two short sentences at most under a bold `**TL;DR:**` header, plus one or two current leads and never more than three: that is the size of a progress update posted while an investigation is still under way. Visual material goes elsewhere, since a chart or flow chart that explains or evidences the cause is turned into an image and sent as its own message. These rules for interim updates belong to `incident-investigate`, a skill in Anthropic's claude-tag-oncall plugin for @Claude in Slack.